**Q: Writing an internal wiki note: "set `output_config.effort` everywhere you use Claude." Accurate?**

Only for the Messages API. Effort, the setting that trades response thoroughness against token use, lives in a different place in each product:

- **Messages API:** set `output_config.effort` on the request.
- **Managed Agents:** set `effort` on the agent's model object, or in a session's model override.

Your note should also cover the unset case. Both products apply a default level when you supply no value, but the defaults don't always agree. For some models, the level that Managed Agents falls back to differs from the Messages API default, so a team using the same model through both products should set effort explicitly if it wants a known level in each.